**Our proxy is strict about unrecognized fields and refuses the fallback bits that self-hosted Claude Managed Agents sends. Can I switch those off?**

Yes. A model gateway that you name in `ANTHROPIC_BASE_URL`, which is the setup that keeps the default `anthropic` provider, might reject the server-side fallback field or header. If every turn fails for that reason, set `inference.model_fallback` to `false` in the server's settings file:

```yaml
inference:
  model_fallback: false
```

Restart your servers after the edit, then run a turn to check. Confirm first that the fallback field or header is what the gateway rejects, because this setting addresses that cause and not other failures, such as a wrong credential.